**Questions about the cursor in the Claude Messages API computer toolset**

*Which action reports where the cursor is?*
The `cursor_position` action does. Its input type is `ComputerCursorPositionInput`, and it gets the cursor's current (x, y) pixel coordinate.

*What happens when a click has no `coordinate`?*
It lands at the current cursor position. This holds for `left_click`, `right_click` and `middle_click`, which click the button they are named after, and for `double_click` and `triple_click`, which click the left button twice or three times. When `coordinate` is given, each acts at that (x, y) pixel location.

*Should the cursor be moved with `mouse_move` before clicking?*
The description of `ComputerMouseMoveInput` says to use `mouse_move` only for hovering without a click, and otherwise to use a click action directly. The action itself moves the cursor to a specified (x, y) pixel coordinate.

*Where does `left_mouse_down` press?*
It presses the left mouse button at the current cursor position and holds it. The counterpart is `left_mouse_up`, which releases the left button.

*Is there a single action for dragging?*
Yes. `left_click_drag` clicks and drags the cursor, beginning at `start_coordinate` and ending at `coordinate`.

*How is text entered on the keyboard?*
The `type` action handles that. Its input, `ComputerTypeInput`, has a `text` string, and that string is typed on the keyboard:

```json
{"text": "quarterly report"}
```